For analytics on user activity in an organization, the request is GET /v1/organizations/analytics/users. Go developers working with the Anthropic SDK, anthropic-sdk-go, get the results as `anthropic.BetaAnalyticsUserActivity` items held in a `*pagination.PageCursor`. The call is in beta, and it is made with `client.Beta.Organization.Analytics.Users.List`, on the Users resource nested under Analytics.

```go
// client is the SDK client and ctx is a context.Context.
// query is an anthropic.BetaOrganizationAnalyticsUserListParams value.
page, err := client.Beta.Organization.Analytics.Users.List(ctx, query)
// page is *pagination.PageCursor[anthropic.BetaAnalyticsUserActivity]
```